Allowing Inference hooks for an organization and having prompts inspected are two separate things in the Compliance API's effective organization settings. To find out whether inspection of prompts takes place, read `inference_hooks_configuration`. The permission alone, which admins set with "Allow for your organization" under "Inference hooks", is what the Boolean `inference_hooks_enabled` reports.